Next month a grant-writing service moves to Claude Fable 5. Today its backend makes a call, blocks until the draft returns and drops the request after a short limit tuned for quick replies. Applicants see nothing until the end.

That design needs attention first, because Claude Fable 5 takes long turns: hard requests can last many minutes at higher effort settings, and autonomous runs can last hours. Three things should be adjusted before the migration:

1. Client timeouts, so that a long request is not cut off.
2. Streaming.
3. User-facing progress indicators, so that applicants can tell work is under way.

The team should also consider restructuring its harness, the code that launches and supervises runs. Instead of blocking on each draft, the harness can check on runs asynchronously, for example with a scheduled job.